**Q: I'm new to streaming with the Claude Messages API. After an interruption, how am I supposed to know whether the text stopped mid-word? Is there some trick so I don't have to guess about spaces?**

Yes: drop the last word of the saved text before you send the resume request. What remains ends on a whole word, so the question of a half-finished word goes away. When the resumed text comes back, restore the space that followed that final whole word. Skip the space if the resumed text already begins with a space or with punctuation. This technique relies on word boundaries, so it works in languages that put spaces between words. The resume method itself, sending Claude the saved text and asking it to continue, applies to text only and to Claude 4.6 and later models.